A call-site cleanup is the reduced form of the `anthropic` Python SDK's 0.x to 1.x upgrade, used when the project already runs 1.x. The dependency bump, meaning the edit to the version requirement, is skipped. What remains is reviewing the code that calls the Claude API for leftovers from 0.x, for example `completions.create` from the removed Text Completions API or imports of the removed `LegacyAPIResponse` class.